Responses recorded from a running legacy system can contain session cookies, passwords or tokens. To keep those values out of saved files and out of displayed output, Anthropic's Code Modernization plugin has Claude swap each one for a fixed fake value ahead of any save and forbids printing the original. This handling of secrets during baseline recording is specified in Step 0 of the plugin's `modernize-transform` command.